A hobbyist building a greenhouse monitor has three sensor readings ready to send back to Claude. He was planning to prefix each value with a label such as "answer two" so that Claude could tell which reading belongs to which request.

The Messages API already has a field for this. Each tool call arrives as a `tool_use` block with its own `id`, such as `toolu_02`. Its result goes back in a `tool_result` block, and that block's `tool_use_id` holds the `id` of the call it answers. In Python, where `call` is one `tool_use` block:

```python
result = {"type": "tool_result", "tool_use_id": call.id}
```

He then sets `result["content"]` to the reading, as a string or a list of content blocks. Every `tool_use` block gets one `tool_result`, and all of them go together in the next user message.